Feedback from Ben's director arrives in three lines: one slide is too crowded, two others repeat each other, and the recommendations read like a memo. Ben, a product manager, doesn't want to rebuild a deck that mostly works.

Iterative refinement with Claude for PowerPoint fits here. The add-in, generally available on Pro, Max, Team, and Enterprise plans, tightens or restructures an existing deck and can edit specific slides without regenerating everything. Ben can turn each comment into its own prompt. For the crowded slide: "Simplify the text on slide 3, it's too dense." For the overlap: "Combine slides 5 and 6 into a single summary." For the memo-like ending: "Make the recommendations section more visual." Claude iterates on feedback while preserving formatting and template compliance, and Ben reviews the changes before he finalizes the deck.